**The prompt for an impact report in Claude**

An effective impact report prompt gives Claude five kinds of information. It says who is writing and for which organization, such as a program director at a tutoring nonprofit. It names the audience, for example the board, major donors and foundation funders. It describes the uploaded data. It lists the sections needed: executive summary, data visualizations, narrative sections, demographics, financial overview and next year's goals. Finally, it sets design quality and tone, such as sophisticated design with a confident but authentic, mission-focused voice.